`scvi.model.SCVI` is the class that creates the scVI model in the scRNA-seq integration reference of the bio-research plugin's scvi-tools skill. The dataset `adata` is first registered with `setup_anndata`, which names the counts layer and the batch column. In the constructor, `n_latent` is the number of latent dimensions and `n_layers` is the encoder/decoder depth. `gene_likelihood` takes "nb" (negative binomial) or "zinb".

```python
scvi.model.SCVI.setup_anndata(adata, layer="counts", batch_key="batch")

model = scvi.model.SCVI(
    adata,
    n_latent=30,
    n_layers=2,
    gene_likelihood="nb"
)
```